Four tasks occupy an MCP client between registration and the moment the user sees a browser window: recording the issuer it expects, choosing scopes with the scope selection strategy, including the `resource` parameter, and generating PKCE parameters. The 2026-07-28 Model Context Protocol specification places them there in its authorization flow for HTTP-based transports. With those done, the client launches the browser, passing `code_challenge` and `resource` along with the authorization URL.